**Q: If I set `betas` on the `anthropic_beta_bedrock_memory` Terraform data source, that replaces the default beta header, so I have to list the Managed Agents value myself, don't I?**

You don't need to. The `betas` argument adds values and replaces nothing. It is an optional List of String on the Anthropic Terraform provider's `anthropic_beta_bedrock_memory` data source, and it names values to send in the `anthropic-beta` header.

Those values go out in addition to two other sets. One is `managed-agents-2026-04-01`, which is always sent. The other is whatever `betas` the provider itself is configured with. The header therefore carries `managed-agents-2026-04-01`, the provider's `betas`, and the values you list on the data source.